**A URL allowlist stopped matching after I switched Claude versions**

*My fetch tool handler checks whether the serialized input equals a saved string containing a URL. Same prompt, same schema, newer Claude model, and now the check fails. Did the model start picking different URLs?*

Probably not. Claude model versions differ in how they escape forward slashes and Unicode characters when a tool input is serialized as JSON, so code that compares raw strings can break on a newer model. Two texts can differ and still hold the same value, as this Python example shows:

```python
import json

a = '{"path": "docs/intro"}'
b = '{"path": "docs\\/intro"}'

a == b                          # False
json.loads(a) == json.loads(b)  # True
```

Parse the input with `json.loads()` (or `JSON.parse()` in JavaScript), then compare the resulting values against your allowlist.